**Troubleshooting: signed upload URLs for Claude file transfers**

These entries apply to a remote MCP server that receives files from Claude through the experimental `io.modelcontextprotocol/files` extension, which is expected to have breaking changes. Claude transfers files for connectors added from the Connectors Directory. The server answers Claude's first tool call with an upload target, often a signed URL into a bucket, and Anthropic's servers send the bytes there.

**The signature doesn't cover the headers.** Where a signature can cover headers, it should cover two: `Content-Length` and a write-once condition that the storage enforces, for example `If-None-Match: *`. Both belong in headers rather than the query. Put the condition in the target's `headers`. Don't list `Content-Length`, because on a target without `form` Claude fills it in from the file's `size`.

**A `boto3` URL covers neither header.** In some regions the default signature includes neither one. In Python, create the client with the bucket's region and this configuration:

```python
Config(signature_version="s3v4", s3={"addressing_style": "virtual"})
```

**The URL points at a shared host.** Check the bucket's name. A dot in it puts the URL on a host that all customers share, so use a bucket with no dot.

**The query contains `x-amz-checksum-crc32=AAAAAA%3D%3D`.** That value is the checksum of an empty body. Create the storage's JavaScript client with `requestChecksumCalculation: "WHEN_REQUIRED"`.

**Users see files before the tool has run.** The URL is probably pointing at the final destination. Give each URL its own randomly named place in a staging location that takes one write and enforces the declared size, and show nothing staged to users until Claude's second call succeeds.